Field technicians at a solar installer call the office from rooftops, and the dispatcher keeps wondering whether choppy video comes from a bad connection. The company's developer wants the app, built on the Zoom Video SDK for Web, to flag weak connections as they happen.

The SDK reports this in real time through the `network-quality-change` event. Its payload has a `type`, either 'uplink' or 'downlink', which names the direction, and a `level` from 0 to 5, where 5 is best. The example in the Zoom plugin's Video SDK reference treats any level below 2 as poor and logs a warning:

```javascript
client.on('network-quality-change', (payload) => {
  if (payload.level < 2) {
    console.warn(`Poor ${payload.type} network quality: ${payload.level}`);
  }
});
```

Because the message includes `payload.type`, the warning says which direction is struggling.